**Getting better structured verdicts from Claude Sonnet 5.5 within a message thread**

A chess-coaching app keeps each lesson in a Claude API message thread (`thread`), includes the advisor tool in `tools`, and receives move evaluations as JSON through `output_config.format`. Its evaluations of complex positions are too shallow. Here is what the developer can and can't adjust.

**Asking for reasoning in the text block won't work.** `output_config.format` is compatible with thinking, but the text block carries only the JSON. Thinking is the place where Claude Sonnet 5.5 works out the evaluation, so deeper analysis means deeper thinking.

**Effort comes first, the prompt second.** For thinking that is more frequent or more thorough, raise `output_config.effort`, the setting for how much work goes into the whole response. After that, steer thinking from the prompt, for example by telling Claude to examine the opponent's strongest replies.

**The `thinking` setting stays as the thread began.** It is fixed for the thread, apart from `display` and `block_binding` (a field that needs the `thinking-binding-controls-2026-08-01` beta). A thread that started with `"between_tools"`, which turns off up-front thinking, can't switch to `"adaptive"`. In an adaptive thread, the developer can still change `display` from Sonnet 5.5's `"omitted"` default to inspect summaries:

```json
{"thinking": {"type": "adaptive", "display": "summarized"}}
```

**The advisor isn't governed by this field.** In a request with the advisor tool, `thinking` applies only to the executor.